# What the Zoom Video SDK for Web Is and How a Session Starts

The GitHub repository anthropics/knowledge-work-plugins holds a partner-built Claude plugin for Zoom, and that plugin includes a reference for the Zoom Video SDK for Web. The reference presents the SDK as a way to build fully customized video applications that run in the browser on Zoom's infrastructure. The developer decides the UI, the branding and the user experience.

Three things are needed before any code runs. The first is a set of Video SDK credentials from the Zoom Marketplace at marketplace.zoom.us, which requires signing in. The second is an SDK Key and Secret. The third is a modern browser: Chrome, Firefox, Safari or Edge.

NPM is the recommended installation route:

```bash
npm install @zoom/videosdk
```

A project that uses a bundler then imports the default export as `ZoomVideo` and follows the SDK's lifecycle, a fixed sequence of five steps: create a client, initialize it, join a session, get the media stream, and start media.

```javascript
import ZoomVideo from '@zoom/videosdk';

const client = ZoomVideo.createClient();                          // 1
await client.init('en-US', 'Global', { patchJsMedia: true });     // 2
await client.join(topic, signature, userName, password);          // 3
const stream = client.getMediaStream();                           // 4
await stream.startVideo();                                        // 5
await stream.startAudio();                                        // 5
```

The third argument to `init` is an options object, and `{ patchJsMedia: true }` is the value used in the plugin's quick start. The plugin's reference labels this order critical. The lifecycle is strict, and breaking it causes silent failures, so a step taken out of turn may not announce itself.